**Annotated script: the life of a federation issuer in the Claude Python SDK**

The script below registers an OIDC identity provider for Workload Identity Federation (WIF) on Claude Platform and then retires it, as you might do when rehearsing a setup in a test organization. The registered provider is called a federation issuer. Run the script with an `org:admin` OAuth token in `ANTHROPIC_AUTH_TOKEN` and with `ANTHROPIC_API_KEY` unset.

```python
import anthropic

client = anthropic.Anthropic()
issuers = client.organization.federation.issuers       # (1)

created = issuers.create(                              # (2)
    name="github-actions",
    issuer_url="https://token.actions.githubusercontent.com",
    jwks={"type": "discovery"},                        # (3)
)
print(f"{created.id} {created.name} {created.issuer_url}")

retired = issuers.archive(created.id)                  # (4)
print(f"archived_at: {retired.archived_at}")
```

**(1)** Issuers sit under `federation`, beside `client.organization.federation.rules`. The TypeScript SDK spells both paths identically. Service accounts sit one level higher, at `client.organization.service_accounts` in Python and `client.organization.serviceAccounts` in TypeScript.

**(2)** This call registers GitHub Actions. The result exposes `id` (an `fdis_` value), `name` and `issuer_url`.

**(3)** GitHub Actions uses JWKS discovery. Swap this argument when the provider differs. `{"type": "explicit_url", "url": "..."}` points Anthropic straight at a JWKS endpoint. `{"type": "inline", "keys": [...]}` uploads the key set itself, which is the choice for a provider that cannot be reached from the public internet.

**(4)** `archive` takes the issuer's ID as its argument and returns the issuer with an `archived_at` field. A service account is retired through the matching call, `client.organization.service_accounts.archive("svac_...")`, and its response includes `archived_at` too.